One terminal manages the stack and another talks to the server when you redo later changes in a Docker Compose restore of self-hosted Claude Managed Agents. The split exists because the terminal where you point your client at the server holds the client's variables, and Compose would hand them to the server. Set up the client in the second terminal, do your record and key corrections in it, and never run `docker compose` from it.